An engineering student asks Claude study questions in Farsi, and the answers regularly contain English terms alongside the Persian sentences. Before adding a plugin to tidy up those replies, he wants to know what it actually contains and whether it handles text that runs in both directions.

The Rtl Chat Fixer plugin in the Claude marketplace includes a skill named `rtl-chat`. Its listing says the skill ensures that Claude's chat responses are properly formatted for RTL (right-to-left) text in Hebrew, Arabic, Persian (Farsi), Urdu and other RTL languages. The listing singles out one case in particular: RTL text mixed with English or other left-to-right (LTR) content. That is the student's situation, since his replies combine Farsi with English. He gets `rtl-chat` by adding Rtl Chat Fixer through the "Add to Claude" link on its marketplace page.